**Getting a document to Claude immediately**

When a prompt already carries a document's text, Claude has the content at once and the extra tool calls that would otherwise fetch it become unnecessary. That gain in efficiency is the main reason to read content from a Model Context Protocol (MCP) server ahead of time and insert it into the prompt. The MCP mechanism that makes server data available this way is called a resource.